Continuous integration for a Java parking-garage kiosk assistant fails on a single test. The test assembles a bare fake request by hand, feeds it to the code that adds a kiosk ID, and checks the result. It now crashes with an `IllegalStateException` while the fake request is still being built.

The fake is an `HttpRequest`, used here to exercise an interceptor (code that alters requests before sending). In the Claude API Java SDK release for API version `2026-10-21`, an `HttpRequest` requires a base URL, and `build()` throws `IllegalStateException` when none is set. Version 2 accepted the omission. Set the URL on the builder:

```java
HttpRequest request = HttpRequest.builder()
    .method(HttpMethod.GET)
    .baseUrl("https://api.anthropic.com")
    .build();
```

The rule affects requests that application or test code builds itself. Requests created by the SDK already carried a base URL, so the kiosk's ordinary Claude calls need no edit for this change.